A school-scheduling product uses one Claude model to draft term timetables, and some drafts double-book rooms. The lead engineer has already sketched a design in which a second, stronger model supervises the first.

That design is premature. The order that Anthropic recommends is to tune one model before adding another. Step one is an effort sweep: run the same timetable tasks on the current model at each effort level and record score and spend. Most workloads end there, because some setting meets the need.

If the sweep shows a gap that no setting closes, step two is to price the stronger model running alone at low effort. A two-model pairing comes up only after that, and it is worth building only if it beats the single model's whole curve of score against spend.